The `postgres` value of `store.backend` (`CMA_STORE__BACKEND`) makes a self-hosted Claude Managed Agents server keep its data in PostgreSQL.

```yaml
store:
  backend: postgres
```

With this value, `store.database_url` (`CMA_STORE__DATABASE_URL`), the PostgreSQL connection string, becomes required, and no default exists for it. All remaining database settings, including those for the connection pool, event polling, migration, and credential encryption, apply only when the backend is `postgres`.